**How to set up skills in Claude on a Free, Pro, Max, or Ultra plan**

Skills are packages of specialized knowledge and workflows that Claude can draw on. Code execution is their prerequisite. This how-to covers individual plans; skills are also offered on Team and Enterprise plans, in Claude Code, and in beta for API users of the code execution tool.

**Turn on the prerequisite**

1. Open Settings > Capabilities.
2. Confirm that Code execution and file creation is enabled. In the updated Settings layout, this option is named Create and edit files.
3. Toggle individual skills on or off as you need them. From your skills list you can enable example skills and upload your own.

**Try a built-in skill**

Anthropic supplies skills to all users, including enhanced Excel spreadsheet creation and manipulation, professional Word document creation, PowerPoint presentation generation, and PDF creation and processing. You don't have to invoke them by name. With Code execution and file creation enabled, a request such as "Create a PowerPoint presentation about Q3 results" causes Claude to use the PowerPoint skill automatically.

**Upload a custom skill**

A custom skill teaches Claude a workflow of your own.

1. Build the skill following the skill structure, and package its folder as a ZIP file.
2. Click "Plugins" in the sidebar, or visit claude.ai/plugins.
3. Click "Add" and choose "Upload plugin."
4. Upload the ZIP file.

The new skill is then listed under Your plugins.

A sidebar that still shows Customize calls for a different path: go to Customize > Skills, click the "+" button, click "+ Create skill," and select "Upload a skill."